`clear_thinking_20251015`, the beta context editing strategy on the Claude API that clears earlier thinking blocks, finds turn boundaries by looking at user messages. One made up solely of `tool_result` blocks continues the turn in progress, while any other user message begins a new turn. If a request's final message begins a new turn, then `"keep": {"type": "thinking_turns", "value": 1}` clears the thinking from all earlier assistant turns.